A short-lived JSON Web Token (JWT) naming the agent and its organization, traded for an access token at an MCP server's authorization server, is how some Claude Managed Agents sessions authenticate. Anthropic does both the signing and the exchange when the session calls the server, then makes the MCP call with the token it got back. The developer's share is a single setup of a `wag` credential in a vault. That JWT is called a grant, and the by-request Claude API beta built on it is workload authorization grants (WAG).